Bearer tokens are the most common token-based method for HTTP and WebSocket Model Context Protocol (MCP) servers in Claude Code plugins, according to the plugin-dev toolkit's mcp-integration authentication reference. The token is sent in the `Authorization` header of the server entry (placeholder URL shown):

```json
{
  "api": {
    "type": "http",
    "url": "https://api.example.com/mcp",
    "headers": {
      "Authorization": "Bearer ${API_TOKEN}"
    }
  }
}
```

The user supplies the value through an environment variable:

```bash
export API_TOKEN="your-secret-token-here"
```